An HTTP 403 from `GET /v1/organizations/claude_tag/slack_workspaces` does not by itself say which method-specific error happened. This beta Claude API call, List Slack Workspaces, returns an organization's set-up Claude Tag Slack workspaces, and all four of its own errors share that status. Code that handles them separately reads `error.details.error_code` from the body and compares it against `organization_level_scoped_api_key_required`, `compliance_configuration_restricted`, `claude_tag_writes_not_enabled` and `api_key_scope_missing`.